Getting OpenTelemetry spans for Claude API calls made through the Anthropic Go SDK depends on ordering: a tracer provider, which produces the spans, has to be registered ahead of the earliest call you want traced. A plain `anthropic.NewClient()` with no arguments is enough after that. The global registration function is `otel.SetTracerProvider`, from the package `go.opentelemetry.io/otel`.

```go
provider := sdktrace.NewTracerProvider(sdktrace.WithSyncer(exporter))
otel.SetTracerProvider(provider) // before the first traced call
client := anthropic.NewClient()
```